An inventory of "every model call made for us" is the goal of a developer at a payroll software vendor, and he plans to build it from his prompt-screening server's logs. Pull request comments and a finished report exist with no matching entries.

His server receives traffic from Inference hooks, which send a Claude Enterprise organization's governed requests out for an allow or deny verdict. Governed requests are those behind a user's conversation or session. Some features that Anthropic runs for the organization make model calls of their own, which aren't governed and aren't sent to the endpoint. They include Claude Approvals (beta), Claude Security scans (beta), Code Review (research preview) and smart reports.

The organization sees the results of those calls but not their transcripts, so his inventory should list these features separately from hook traffic.